**Someone told me `x-api-key` is dead now and Claude Managed Agents only takes bearer auth. Must I rewrite my hand-rolled client?**

No rewrite is needed. Managed Agents endpoints accept the API key in either of two places:

```
x-api-key: <key>
```

```
Authorization: Bearer <key>
```

Your colleague was probably looking at SDK traffic. The Anthropic SDK releases that send `anthropic-version: 2026-10-21` authenticate with the Bearer form, but that describes what those releases send, and `x-api-key` remains a valid way to pass the key. Whichever form your client uses, it still has to include an `anthropic-version` header, plus the `anthropic-beta` header that Managed Agents endpoints require.